**`budget_reached` and where to look for it**

`budget_reached` is the `stop_reason` value that identifies a budget pause in Claude Managed Agents (beta). It matters because `workflow_run.status_idle` doesn't say whether the budget or your interrupt idled a dynamic workflow run. Check the session's `stop_reason` first. While the session reports `requires_action` instead, look for `budget_reached` on a `session.thread_status_idle` event from one of the session's threads. Comparing the session's `usage.list_cost` with its budget is the alternative in that case.